**Q: My notes say that Claude Code on Vertex uses Sonnet 4.5 as the small model by default. Is that still true?**

Those notes describe versions before v2.1.332, when both the `sonnet` alias and the small/fast model on Google Cloud's Agent Platform (formerly Vertex AI) were Sonnet 4.5. With no pinning variables set, the defaults are now:

| Model type | Default value |
| :- | :- |
| Primary model | `claude-opus-5-6` |
| Small/fast model | `claude-sonnet-5-6` |

The small/fast model is the one used for background tasks such as generating session titles. The pinning variables are the `ANTHROPIC_DEFAULT_*_MODEL` environment variables, and setting them to specific Agent Platform model IDs fixes the versions that the aliases resolve to.